# How to ask Claude for coding help with fewer messages

In the Claude apps, the number of messages you can send varies by plan, and every round of clarification uses some of that allocation. These steps keep a debugging or code review conversation short.

**1. Describe your coding environment in the first message.** Give Claude the complete context at the start, before it has to ask. For a failing web service, that could mean the language and version, the framework, the operating system and the way you run the code.

**2. Send all the relevant code together.** For a review or a debugging session, include the entire relevant snippets in one message. If a bug involves a function, the code that calls it and a configuration file, paste all three at once instead of one per message.

**3. Move repeat material into a project.** Use a project for anything you will reference multiple times, such as a style guide or a description of your system's architecture. Documents uploaded to a project are cached, and cached portions count less against your usage limits than new content when you reference them again while they are still cached. Caches expire after a period of inactivity, so the first message after a long break counts that content in full.

**4. Reread before sending.** Check the message for clarity and completeness so that you need fewer follow-ups.

Message length and attachment size also affect usage limits, so include the code that bears on the problem and keep the instructions specific and concise.